**Q: What counts as a "remote session" in the Claude Compliance API? Is it just anything Anthropic hosts?**

Mostly, but not only. A session is a single conversation with Claude, and the Compliance API, whose session endpoints are available only to Claude Enterprise organizations, treats two common kinds as remote: Cowork sessions started on claude.ai web or mobile, and Claude Tag sessions started in Slack. These run in the cloud in Anthropic-managed environments. The wrinkle is Claude Tag, which can also run on a self-hosted runner pool. Those self-hosted Claude Tag sessions still come back from the remote session endpoints under `/v1/compliance/apps/sessions/remote`, so you look for them there even though Anthropic isn't hosting the run.